`implementation("com.anthropic:anthropic-java:3.24.0")` is the Gradle line that installs the Anthropic Java SDK, the library for calling the Claude API from Java. The quoted value has three parts separated by colons: the group `com.anthropic`, the artifact `anthropic-java`, and the version `3.24.0`. A Maven project declares the same three values as XML elements.

```groovy
implementation("com.anthropic:anthropic-java:3.24.0")
```